Rosa leads a small platform team and has to draft next year's engineering plan. Her team runs several Model Context Protocol (MCP) servers, and she wants to know where the protocol is heading on security, tool calling and SDKs before she assigns people.

The MCP roadmap, last updated 2026-11-16, names three priority areas that match her questions. Area 3 is "Agent Identity and Enterprise-Ready Security," area 4 is "Improved Primitives," and area 5 is "Improved SDK Developer Experience."

She should treat these as direction rather than delivery promises. The roadmap describes current thinking, not firm commitments: priorities can shift, an item can arrive in a different form or be deferred, and unlisted work can still land in a release. Rosa can track these areas, but she shouldn't tie a deadline to any one of them.